**`cost-optimize` and its link to preserved thinking**

`cost-optimize` is a `/claude-api` subcommand that stands beside `preserved-thinking-migration` as a sibling; it does not have to be run first. Its audit for mid-task cache-breakers can turn up a prefix edit, meaning a change to content already sent, and that is the same finding as a preserved-thinking break on models such as Claude Fable 5.2 or Claude Haiku 5.5. In the other direction, a fix that keeps `thinking` blocks valid usually appears in the cache-hit numbers that `cost-optimize` looks at.